`passively-stop-share` is a screen share event in the Zoom Video SDK for Web that fires when the local user is forced to stop sharing. The payload is a `PassiveStopShareReason`, a value that gives the reason for the stop. Examples include `'PrivilegeChange'` and `'AnotherShareStarted'`, and these two are not the complete list.

```typescript
client.on('passively-stop-share', (payload: PassiveStopShareReason) => {});

// Reasons: 'PrivilegeChange', 'AnotherShareStarted', etc.
```